A contractor joins a ferry operator's team to help run its timetable-enquiry agent on the company's own infrastructure. Her colleagues already work with self-hosted Claude Managed Agents, but when she opens Anthropic's page on upgrading it, she finds a note about requesting access.

She doesn't need to file a new request. Access to self-hosted Claude Managed Agents belongs to a Claude Console organization. If she is a member of an organization that already has it, she signs in to the Claude Console at https://platform.claude.com, switches to that organization, and reloads the page.

The other route applies to a company that has never been granted access. In that case, the way to ask for self-hosted Claude Managed Agents is to contact the company's Anthropic account team.